A freelance web developer named Tobias has set up a bare-bones virtual machine for a client project and works on it through an SSH session in Claude Desktop. His plugin behaves well on his laptop, yet on the new machine the session shows `A hook of the "<plugin>" plugin gave no usable answer`, with his plugin's name filled in.

A plugin's hook runs a command, and that command can call other programs. For this message, the remedy in a Claude Desktop SSH session is to install those programs on the remote machine, since having them on the laptop doesn't help there. Typical examples are `python3` and `jq`.

Tobias reads the hook's command, sees that it pipes its input through `jq`, and installs `jq` on the virtual machine.